Saving a Claude API key for the `ant` command-line tool ends with a different last step depending on where you work. On Windows, that step is opening a new terminal, because this command takes effect only after you do:

```powershell
setx ANTHROPIC_API_KEY "sk-ant-api03-..."
```

In zsh, the last step is sourcing the file you just appended to:

```bash
echo 'export ANTHROPIC_API_KEY=sk-ant-api03-...' >> ~/.zshrc
source ~/.zshrc
```

A bash user swaps `~/.zshrc` for `~/.bashrc`. Every variant sets the variable that `ant` reads, `ANTHROPIC_API_KEY`.